# Calling Get Project Tag Key with curl

Get Project Tag Key, a beta Claude API endpoint for eligible Claude Enterprise organizations, can be called from a shell like this:

```bash
curl https://api.anthropic.com/v1/organizations/apps/project_tag_keys/$PROJECT_TAG_KEY_ID \
    -H 'anthropic-version: 2026-10-21' \
    -H 'anthropic-beta: ce-project-tags-2026-10-09' \
    -H "Authorization: Bearer $ANTHROPIC_API_KEY"
```

`$PROJECT_TAG_KEY_ID` holds the tag key's ID, which is prefixed `tkey_`. The value in `$ANTHROPIC_API_KEY`, sent as the Bearer token, has to be an organization-level Admin API key with the `read:project_tags` scope.